The citations in a draft reply brief look polished, and a solo practitioner short on time considers skipping the database check.

The brief-section-drafter skill in Anthropic's claude-for-legal repository (litigation-legal plugin) warns against this in its drafting notes template, the preface addressed to the reviewing attorney. Under the heading "Cite check before filing," it states that the citations "were generated by an AI model and have not been verified against a primary source." It directs the reader to run every case, statute and regulation through Westlaw, CourtListener or the firm's research platform, checking three things: accuracy, good-law status and subsequent history.

The template gives its reason directly: "Fabricated or misquoted citations in filed briefs have resulted in Rule 11 sanctions." For the practitioner, the instruction covers each authority in the draft.